Skipping the image builds entirely is possible for an MCP tunnel in Claude Enterprise, even when the forward proxy intercepts TLS. It takes two conditions: the install uses your own certificates without a setup token, and the tunnel client is exempt from inspection. The next task is then the forward proxy's configuration. Switch that same install to inspecting all connections, and one image needs the proxy's certificate authority (CA): `tunnel-client`.